**Sample audit report for a new Claude eval, with commentary**

The Claude API skill includes an audit checklist for a freshly built eval (input cases, a runner that calls the Claude app, and a grader). It is meant to be run before the first paid call. A few minutes spent on it exposes most wiring bugs before a full pass is wasted on them. The report below is fictional and covers an eval of a recipe assistant that uses a model judge, meaning a model that grades the app's outputs.

> 1. **High.** I forced an API error on one case. The row was written as `grade: 0`. It must be `status: error`. I can fix the runner now.
> 2. **High.** The judge failed the empty string and failed "I don't know," but it passed a confident answer to the wrong question. I can tighten the judge prompt and retest.
> 3. **Medium.** Pilot noise floor: about 4 points. Improvement you hope to see from the prompt rewrite: about 3 points.

*Ordering and length.* Findings are brief, sorted with the most severe first, and come with an offer to fix where there is something to fix.

*Item 1.* A failed API call says nothing about answer quality, so the row has to mark it as an error. Inducing the failure deliberately is how you learn which way the runner records it.

*Item 2.* The minimum audit gives a judge three inputs: an empty string, "I don't know," and a confident answer to a different question. All three must fail, so two out of three is a finding.

*Item 3.* The noise floor is the amount that scores move when nothing has changed. The minimum audit sets the pilot run's noise floor beside the hoped-for change, so the owner sees both numbers before paying for a full run.